# Team convention: names and IDs for our custom skills

Several names surround a custom skill (one we author and upload) in Claude Managed Agents, which is in beta. These rules keep them apart for our services in Python, Java, PHP, C# and Go.

**Rule 1. Attach by ID, never by display name.** In an agent's `skills` array, `type` decides what `skill_id` holds. With `"custom"` it holds the `skill_*` ID returned when the skill was created. With `"anthropic"` it holds the short name of a pre-built skill, for example `xlsx`.

**Rule 2. Treat display names as labels.** `display_name` is optional at creation, accepts up to 255 characters, and is allowed to repeat within a workspace. Two skills can therefore show the same label, so it cannot tell them apart.

**Rule 3. Write the `name` field in `SKILL.md` with care.** That value becomes the display name whenever `display_name` is omitted.

**Rule 4. Use the spelling of the SDK at hand.**

| Python | Java | PHP | C# and Go |
| --- | --- | --- | --- |
| `display_name` | `displayName` | `displayName` | `DisplayName` |
| `skill_id` | `skillId` | `skillID` | `SkillID` |
| `skills` | `skills` | `skills` | `Skills` |
| `type` | `type` | `type` | `Type` |
| `version` | `version` | `version` | `Version` |

Java and PHP agree on `displayName` but differ on the ID field, where PHP capitalizes the final letter as well.

**Rule 5. Manage what already exists.** Custom skills in a workspace can be listed, retrieved, versioned and deleted after creation. List them before uploading something that may already be there. When exact request or response fields for creation matter, consult the Create Skill API reference, which defines both schemas in full.